**Our `anthropic` Python client handles everything else we do with Claude, so I expected it to fetch the Linked billing approval URL too. What does the code look like?**

No SDK covers `auth.claude.com`, so this step of Linked billing (Claude Platform OAuth, beta) is a direct HTTP call. `httpx2` comes with the Anthropic SDK. Post the pushed authorization request, check for success, read `request_uri`, and build the URL. Here `body` is the dictionary of request fields, such as `client_id`, `scope`, `user_profile_id`, `state`, `code_challenge`, and `client_assertion`:

```python
from urllib.parse import urlencode
import httpx2

response = httpx2.post("https://auth.claude.com/v1/oauth/par", json=body, timeout=10)
if not response.is_success:
    raise RuntimeError(f"Request failed: {response.status_code} {response.text}")

query = {"client_id": CLIENT_ID, "request_uri": response.json()["request_uri"]}
approval_url = f"https://auth.claude.com/oauth/authorize?{urlencode(query)}"
```

Redirect the customer's browser to `approval_url`.